# User Products and Installation Information in the GNU GPL v3.0

Section 6 of the GNU General Public License v3.0, reproduced for FFmpeg 7.0.2 in THIRD_PARTY_NOTICES.md of the anthropics/skills repository, sets a special rule for object code that reaches people in household goods.

A "User Product" is either a "consumer product", meaning tangible personal property normally used for personal, family or household purposes, or anything designed or sold for incorporation into a dwelling. Doubtful cases are resolved in favor of coverage. "Normally used" looks at the typical or common use of the class of product, regardless of the particular user's status or habits. Substantial commercial, industrial or non-consumer uses do not change the classification unless they are the product's only significant mode of use.

"Installation Information" means any methods, procedures, authorization keys or other information required to install and execute modified versions of a covered work in that product, from a modified version of its Corresponding Source (the source code needed to generate, install, run and modify the work). It must suffice to ensure that modified object code is in no case prevented from functioning, or interfered with, solely because modification has been made.

The two definitions meet in one duty. When object code is conveyed in, with or specifically for use in a User Product, as part of a transaction transferring the right of possession and use in perpetuity or for a fixed term, Installation Information must accompany the Corresponding Source. The duty does not apply if neither the conveyor nor any third party retains the ability to install modified object code, as with a work installed in ROM.

Continued support service, warranty and updates are not required for a work the recipient modified or installed, or for the product holding it. Network access may be denied when the modification itself materially and adversely affects the network's operation or violates its communication rules and protocols.